A real-estate site turns free-text property descriptions into listing records. Its old trick was to require a call to one tool so that the answer always arrived as fields. The developer needs an equivalent on Claude Opus 5.6, where the `tool_choice` types `any` and `tool` return a 400 error.

The replacement is `tool_choice` type `auto`, combined with strict tool use (`strict: true` on the tool) or with structured outputs. Because `auto` doesn't force a call, the prompt should say when the tool applies, for example by telling the model to record every property description with the listing tool.

One assumption in the old code no longer holds. Claude Opus 5.6 might not call the tool, so a response can arrive with no `tool_use` block. The site's parser must check for that block and handle its absence before trying to save a listing.